Bash and file edits work fine for a bakery chain's ordering agent, yet it never finds the notes on each shop's weekly flour usage that were attached to its session. The chain's PHP developers run tools on their own server through a Claude Managed Agents (beta) `self_hosted` environment, served by `ant beta:worker poll`.

The choice of worker explains the gap. The `ant` CLI worker supplies its fixed set of built-in tools but does not mount `memory_store` resources, the Anthropic-hosted stores that hold such notes. On a self-hosted environment, only the `EnvironmentWorker` in the Python, TypeScript or Go SDK handles them. Staying in PHP won't help, since the C#, Java, PHP, Ruby and Rust SDKs lack this support. Self-hosted sessions on Claude Platform on AWS and on Claude Models on Google Cloud (Anthropic managed) can't use memory stores at all.